# Questions from plugin authors about Claude's directory

Authors who work with plugins often also have skills or an MCP server to distribute. These answers cover how those pieces relate to the Connectors Directory and its developer portal at claude.ai/directory/manage.

**Can I submit a skill by itself?**
No. Skills aren't a submission type of their own. The way to distribute them through the directory is to bundle them in a plugin.

**My plugin points at my remote MCP server. Should the server get its own listing?**
Yes, submit it as a connector too. That listing is what gives your organization the server's details, its authentication configuration and its dashboard, and it makes pairing the connector with your plugin possible.

**Do connector submissions need a different account from plugin submissions?**
Connectors and plugins share the same plan, role and organization requirements. The portal is open to anyone on a paid Claude plan.

**What do I agree to when I submit the server as a connector?**
Your server must comply with the Anthropic Software Directory Terms and the Anthropic Software Directory Policy, as all servers in the directory must. Submitting also commits you to three things:

* maintaining the connector's security and functionality
* responding to security issues promptly
* providing accurate descriptions and documentation

**What if the server in my plugin is local?**
Keep it in the plugin. A local MCP server can't be submitted as a connector on its own, and a plugin is how the directory distributes it.